A language-tutoring app signs in to the Claude API with short-lived tokens. Its developer worries that a brief network blip during renewal will interrupt a lesson, and she has started sketching her own cache with a fallback.

The Anthropic SDK already handles this for Workload Identity Federation, the feature that exchanges an identity provider's JWT for an Anthropic access token. The SDK caches the token and makes its first renewal attempt, called the advisory refresh, 120 seconds before expiry. That attempt is a new token exchange. When the token endpoint is unreachable at that moment, the SDK goes on serving the cached token, which is still valid for roughly 90 more seconds.

The tolerance ends at the mandatory refresh, 30 seconds before expiry, where a failed exchange produces an error. Her app needs no custom cache: it constructs the client without an API key and calls the API as usual.